Posters for a community theater have to reach five local event calendars, each through its own web form. A volunteer built a TypeScript agent on the Anthropic SDK's browser toolset (beta), and her driver class `MyBrowser` implements the `file_upload` member. To let Claude attach the posters, she constructs it with a file policy:

```typescript
import { BetaNodeFilePolicy } from "@anthropic-ai/sdk/helpers/beta/toolsets/node";

const browser = new MyBrowser(backend, {
  configs: { file_upload: { enabled: true } },
  confirm: makeConfirm(),
  urlPolicy,
  filePolicy: new BetaNodeFilePolicy({
    uploadRoots: ["/task/uploads"],
    downloadDir: "/task/downloads",
    exposeDownloadPaths: false
  })
});
```

The import path ends in `/node`. Her own `makeConfirm()` returns the approval callable, which answers `true` or `false` before each call and is required once `file_upload` is enabled. `urlPolicy` is her function that vets `navigate` URLs. Only the posters go in `/task/uploads`, and the browser must share the SDK process's filesystem for the policy to protect it.